`capital-allocation` is the skill in the Daloopa plugin for Claude that examines how capital is deployed. Its entry in the Claude marketplace listing reads: "Deep dive into capital deployment, buybacks, dividends, and shareholder yield." The description names four subjects, and the skill is one of six financial analysis skills that the listing shows as included with the plugin.